**Bootstrap server and telemetry defaults in Claude Desktop on 3P**

A bootstrap server is one of the places from which Claude Desktop on third-party (3P) can get its configuration. On devices configured this way, both telemetry categories start out off. Essential telemetry (crash, error, and performance reports) is sent only if the server's response sets `disableEssentialTelemetry` to `false`. Non-essential telemetry (product analytics) is sent only if the response sets `disableNonessentialTelemetry` to `false`. Setting `disableEssentialTelemetry` to `true` also stops product analytics, so keeping analytics on requires both keys to be `false`.